**Is on-demand compaction out of beta anywhere?**

*Our team tracks which dependencies are still in beta. I'd guess the first-party Claude API has graduated this one and only the clouds lag behind. Correct?*

No, the status is the same everywhere. On-demand compaction, which lets your application request a conversation summary with the `compaction` parameter, is in beta on every platform that offers it:

- Claude API
- Amazon Bedrock
- Claude Platform on AWS
- Claude Models on Google Cloud (Anthropic managed)
- Claude Models on Google Cloud (Google managed)
- Microsoft Foundry

The beta is named `compact-2026-09-04`. Amazon Bedrock's `bedrock-runtime` also offers the feature in beta, through the InvokeModel API, and there the beta is sent in the request body.